**Q: I assumed my environment key would cover anything under `/v1/environments`. It gets rejected when I fetch a work item. Should I send the item's `secret` instead?**

No, that will be rejected as well. The Claude API's beta Get Work Item endpoint, `GET /v1/environments/{environment_id}/work/{work_id}`, which looks up one unit of work in a self-hosted environment, refuses both the environment key and the work item's `secret`. What it accepts is a Claude API key:

```bash
-H "Authorization: Bearer $ANTHROPIC_API_KEY"
```

The credential changes if you reach Claude through a cloud platform. On Claude Platform on AWS, or on Claude Models on Google Cloud (Anthropic managed), you use that platform's own credentials in place of the Claude API key.